Priya starts a new job as a backend developer and needs to work in the Claude Console, where her company already has an organization. She doesn't know who manages it, and she would rather not set up a personal account that sits apart from her team.

Organization discovery in the Claude Console fits her case. When she starts the Console sign-up flow with her business email address, it lets her find her company's existing organization and join it instead of creating a personal account. Depending on how the organization is configured, she is either added automatically or she sends a request to join.

Two conditions apply. An Admin must have enabled the feature for the organization, and the organization can't have single sign-on (SSO) enabled.